After receiving twenty results, whoever calls a freelancer's search tool cannot tell whether anything is left or where to continue. The sample search tool in the mcp-builder skill's Node/TypeScript guide (Anthropic's anthropics/skills repository, v1 of the MCP TypeScript SDK) reports both in its output. The object holds `total` (all matches found), `count` (results in this response), `offset` (the current position), the list of users, and `has_more`. The last lines of the object compute the paging values:

```typescript
has_more: total > params.offset + users.length,
...(total > params.offset + users.length ? {
  next_offset: params.offset + users.length
} : {})
```

`has_more` is true when the total exceeds the offset plus the number of users returned. `next_offset`, the offset for the next page, equals `params.offset + users.length` and appears only when more results remain; on the last page the field is absent.